`claude-sonnet-5-6` is the name used for Claude Sonnet 5.6 on Claude Platform. The model offers the best combination of speed and intelligence for well-scoped coding, agent, and enterprise workloads. Its default effort level is `medium`, one of the points on which it differs from its predecessor: Claude Sonnet 5.5 defaults to `high`. A team that swaps in the newer model and wants to remain at `high` effort has to set that level explicitly.